Silence from Anthropic does not prove that nothing happened to a Claude Managed Agents resource. A `session.status_terminated` notification that failed on each of its tries simply disappears: no queue holds it and no notice reports the gap, so the receiving application cannot tell a lost event from a quiet session. Each event gets at most three tries at each endpoint. For this reason Managed Agents webhooks cannot serve as a durable log, and current state comes from listing or fetching the resource.